**Q: Our Global Admin wants to know what she'll actually see before she agrees to approve the Claude Office add-in for SSO. Can you walk me through it?**

The `/claude-for-msft-365-install:consent` command instructs Claude to print the Entra SSO admin consent URL and to tell you to open it in a browser where a Global Admin for your tenant is signed in. She will get a permissions screen that lists what the add-in reads: the user profile and extension attributes. Once she clicks Accept, the browser lands on a confirmation page that says "Admin consent granted, you can close this tab." This approval is needed only when the add-in manifest sets `entra_sso=1`, and it is done once for the tenant.